Title, severity, location and line numbers are the details that come with each security finding in a scan of code written or modified in Claude Code with one particular plugin. That plugin is Aikido Security, which is powered by the Aikido MCP server and includes all four fields in every finding.